External sharing and Email invitations outside your organization, the two Claude settings that let artifacts leave a Team or Enterprise organization, do not apply to two kinds of artifact. One kind connects to other websites. The other contains an uploaded file that is still being checked or didn't pass the check. Both stay inside even with the settings on. Remaining artifacts, including docs and those that use connected apps or ask Claude questions, can leave when the settings allow it.